Keeping two organizations is the right setup when only part of a company's Claude API usage needs HIPAA coverage. Traffic without that requirement, if left in the HIPAA-enabled organization, might be rejected with `400` errors, so it goes in an organization of its own. The reason for the split is that Anthropic enforces HIPAA readiness at the level of the organization.